A beta header is how a request on Claude Platform gets access to something that is not yet part of the standard API, either an experimental feature or a new model capability. One example is `interleaved-thinking-2025-05-14`, which Claude Haiku 4.5 and Claude Opus 4.5 need on the Messages API, together with the deprecated extended thinking, in order to think between tool calls.